**Pasting an Owner's token at a silent prompt to generate tunnel certificates**

An Owner has handed you a token, and `data/` still needs a CA and a server certificate for the proxy of your Claude Enterprise MCP tunnel. A subshell reads the token silently, exports it as `API_TOKEN`, and passes it to a one-off container:

```bash
(
  printf 'Setup token: '; read -rs API_TOKEN; echo
  export API_TOKEN
  docker compose run --rm -T -e API_TOKEN setup </dev/null
)
```

Both certificates land in `data/`, and a CA that's already there is retained. This is the setup token option on Docker Compose, which depends on the beta tunnel certificate API.